One session's code should never be able to open the whole file store, yet that can happen if a bucket trusts the cloud role of a Docker Compose host. Session code could take over that role, and every file would then be within its reach. Operators of self-hosted Claude Managed Agents close this gap by giving the bucket a credential of its own and handing it to the server. The requirement covers Docker Compose deployments that use a bucket as the store for the Files API, a preview feature on self-hosted servers.